Workload Identity Federation for the Claude API has three prerequisites. The person setting it up needs the admin role in the Anthropic organization. An identity provider that supports OpenID Connect (OIDC) must be available, with a reachable JWKS endpoint that serves the public keys used to verify token signatures; for air-gapped clusters, a JWKS document to paste takes the endpoint's place. Finally, the workload has to be able to obtain an identity token from that provider.